Claude has a set of connectors available in a bookstore chain's inventory channel, although that channel's ID never appears in the developer's list of attachments. His script compares channel IDs only.

The Claude Tag API (beta, Claude Enterprise organizations only) calls each attachment of a Bundle, a named set of access, a target. Every target has a `btgt_` ID, a `created_at` and a `type`. The type `slack_channel` comes with an `slch_` ID in `slack_channel_id`. The type `slack_workspace` comes with an `slws_` ID in `slack_workspace_id`:

```json
{
  "type": "slack_workspace",
  "id": "btgt_011CZkZuMc3dVk7xQpGw9StZ1CZkZxRe6gTk9uNyVs4adJ",
  "slack_workspace_id": "slws_011CZkZnWa7xPc3uJfZe5LgT",
  "created_at": "2026-09-12T08:17:02Z"
}
```

A workspace target also covers that workspace's channels. His script should branch on `type` and treat a workspace target as applying to the workspace's channels, which would explain the inventory channel.